# Porting Guide: Moving Tool Additions to Bedrock Mantle or Vertex (Python)

Mid-conversation tool changes (beta) let an application add or remove Claude's tools between turns through blocks on a system message. The way a tool can be added depends on the platform.

**Starting point.** On the Claude API, Claude Platform on AWS, Claude Models on Google Cloud (Anthropic managed) and Microsoft Foundry, the beta header `inline-tools-2026-09-15` allows changes by value or by reference. By value means that the `tool_addition` carries the full definition, as `{"type": "tool_definition", "definition": {...}}`. During the beta, the computer use and browser use tools cannot be defined that way.

**Destination.** Bedrock Mantle and Vertex offer one header for the feature, `mid-conversation-tool-changes-2026-07-01`, and it works by reference only. A reference can only name a tool that is already in `tools[]`.

**Porting steps.**

1. Replace the header with `mid-conversation-tool-changes-2026-07-01`.
2. List every tool that the application might add later, and declare each one in `tools[]` from the start.
3. Set `"defer_loading": True` on those that should start hidden. The request knows them, but they stay out of the model's context.
4. Rewrite each addition as a `tool_reference`.

```python
tools = [
    {"name": "get_weather", "description": "Get weather",
     "input_schema": {"type": "object", "properties": {"city": {"type": "string"}}}},
    {"name": "get_forecast", "description": "Get 5-day forecast",
     "input_schema": {"type": "object", "properties": {"city": {"type": "string"}}},
     "defer_loading": True},
]

# Later, when the forecast tool should become visible:
messages.append({"role": "system", "content": [
    {"type": "tool_addition",
     "tool": {"type": "tool_reference", "name": "get_forecast"}},
]})
```

Without `inline-tools-2026-09-15`, no block can change a tool's definition under the same name, so each tool's text stays frozen for the conversation and new text goes out in a new conversation.